An employee signed in with a Claude Enterprise account might use Claude Code from an IDE extension, the terminal, or Claude Desktop, run Cowork in Claude Desktop, or work with Claude for Microsoft 365 in Word, Outlook, Excel, or PowerPoint. The same person might open the Claude Science desktop app, a Claude add-in for Google Slides, Sheets, or Docs, or Claude in Chrome's classic side panel and scheduled shortcuts, all of which have beta coverage. The Compliance API classifies these conversations on the user's machine as local sessions.